**Spaces and slashes in a hand-built link**

Tomás is assembling a link to start a Claude Code session on his iPhone. He has pasted the sentence "Fix the failing test" and the repository name `anthropics/claude-code` into it exactly as written, and he wonders whether the spaces and the slash are allowed.

They need to be encoded. In `claude://` links to the Claude mobile apps for iOS and Android, all parameter values must be URL-encoded, meaning special characters are replaced with percent codes. A space becomes `%20` and a slash becomes `%2F`:

```
claude://code/new?q=Fix%20the%20failing%20test&repo=anthropics%2Fclaude-code
```

Here `q` carries the text that prefills the new-session composer, and `repo` names the GitHub repository to pre-select. The rule covers every parameter value, not only these two. Tomás also needs Claude Code access on his account for the link to work.